**Q: No ad connector. What file do I send Claude for the ad-manager review, and what comes back?**

In the CSV path modeled by the ad-manager skill in Anthropic's Small Business plugin, Claude asks you to go to your ads platform, export the last 30 days as a CSV broken down by campaign, and send it that file. The skill's example wording is:

```
No ad connector on this account, so we'll work from your export — same
analysis either way. In your ads platform: export the last 30 days as a CSV,
broken down by campaign. Send me that file and I'll have the read and the
recommended changes back to you, with the exact clicks to make each one.
```

In return you get Claude's read of the account, its recommended changes, and the exact clicks needed to make each change.